**Our Claude Tag Bundle has `acme-labs/*`, and I want one repo in that org excluded. What are my options?**

An `owner/*` entry covers everything that Claude's GitHub App reaches in that GitHub organization. To take one repository out, replace `acme-labs/*` with individual entries for the repositories you want to keep, and send that list as an update through the Claude Tag API (beta, Claude Enterprise organizations only).

Expect two consequences. The list stops covering repositories that the GitHub App reaches later, so those need their own entries. Also, the individual entries count as additions even though the wildcard covered them before. Organizations with restricted changes, which include those storing data outside the US, can't add repositories and so can't make this replacement.